To move from one external identity provider to another in Claude API workload identity federation, an administrator cannot edit existing federation rules to point at the new issuer, because the issuer on a rule is fixed. The options are to recreate the rules against the other issuer or to archive them. Only when no live (non-archived) rule references the old issuer will the beta Archive Federation Issuer endpoint (`POST /v1/organizations/federation_issuers/{federation_issuer_id}/archive`) stop rejecting the request with HTTP 400.